**Am I limited to the `ant` CLI and the three SDK workers, or is there a lower-level way to self-host Claude Managed Agents?**

A third route exists. You can call the Environments Work endpoints directly and implement the worker yourself, which gives you more control than the `ant` CLI worker or the Python, TypeScript, and Go SDK workers. In exchange, your code takes over what the SDK workers do, such as acknowledging work items and sending heartbeats.

One platform makes the decision for you. If you use Claude Models on Google Cloud (Anthropic managed), implement your own worker instead of using the CLI or an SDK worker. Self-hosted workers for Managed Agents are in beta.